**The `file://` scheme in MCP**

`file://` URIs identify Model Context Protocol (MCP) resources that behave like a filesystem, for example `file:///project/src/main.rs`. Resources are the data items that a server exposes to clients as context for language models. Specification version 2026-07-28 does not require them to correspond to a real, physical filesystem, since filesystem-like behavior is enough. One mandatory safeguard applies: a server that serves `file://` resources MUST sanitize file paths so that directory traversal attacks are prevented.